After deploying by hand, a cloud administrator watches the agent's container start, write its first lines, and then go silent with no error. In riv2025-long-horizon-coding-agent-demo, the archived coding agent on AWS Bedrock AgentCore, that symptom matches a role mismatch described in its CLAUDE.md.

The container runs as the execution role `claude-code-agentcore-role`, not as the `AmazonBedrockAgentCoreSDKRuntime-*` role. The CDK parameter `agentCoreRoleName` must match that execution role. With the wrong name, the Secrets Manager, SSM and CloudWatch policies attach to the wrong role, and the container silently crashes with no logs after handler init. A manual deploy passes the role name this way, along with the existing VPC's ID:

```bash
cdk deploy -c agentCoreRoleName=claude-code-agentcore-role -c vpcId=...
```

The Makefile's `deploy-infra` target now passes the correct defaults automatically, so `make deploy-infra` avoids the mistake.